**Web search in the Claude Office add-ins**

Web search in Claude for M365 works with a Claude account sign-in. Through third-party platforms, it works on Vertex AI direct, on Foundry direct, and on LLM gateways that the add-in detects as routing to Vertex AI, Microsoft Foundry or the Anthropic API, in each case only where the provider allows it. It is not available on Amazon Bedrock. The add-in checks whether web search is available when it connects and again when the user changes models.